**Can we automate disconnecting churned accounts from Linked billing, or does a human have to click something?**

Automation works: your back end can end the connection through the API. The manual route is for an Admin of your organization to unlink the customer in the Claude Console. Those are the two usual developer-side ways to end a connection, the tie between a customer's Claude organization and their user profile in Linked billing (beta, part of Claude Platform OAuth).

Plan for the third usual way as well, which you don't control. A customer can unlink your app, and Anthropic won't tell you when they do. Check whether customers are still linked instead of trusting your own records, because the Claude API refuses customer-paid requests once a connection has ended.